A tool call sometimes needs a parameter that has not been supplied, and a model can either ask for the value or make an assumption about it. The Claude Cookbook guide "Retrieval augmented generation" (July 2, 2024) recorded which Claude models of that time leaned which way. Inferring or assuming the absent parameters was more typical of Sonnet, while requesting clarification was more typical of Opus. The comparison dates from 2024 and is not a statement about later versions.